What is an alias for a Claude model, and what is a pinned snapshot? A developer may run into these questions while deciding which identifier to put in an application's configuration, for example when replacing the legacy Claude Opus 5 with Claude Opus 5.6. Claude Platform describes the workings of aliases, pinned snapshots and model IDs together on one reference page, https://platform.claude.com/docs/en/about-claude/models/model-ids-and-versions, whose title is "Model IDs and versioning".